Before a trade show, the sales team at a board-game rules explainer borrows the credentials of the production workspace to rehearse a live demo. Some demo questions come back as 400 errors with the code `storage_not_approved`.

That workspace has Enterprise Frontier Safeguards (EFS) on, which the company offers to its publisher customers. The demo questions are the company's own requests, and a platform's own request is one cause of these approval errors. The fix is to stop sending them through the workspace with EFS on.

A second cause is worth ruling out if a real publisher's traffic gets the same refusal: the request may not carry an approved user profile ID. For customer traffic, the developer checks that the ID is on the request and that it belongs to a user profile Anthropic has approved.